Traffic to a museum's self-hosted Managed Agents server, which hosts its exhibit-guide agents, passes through a load balancer and then a reverse proxy that forwards only an approved list of paths. The server's release and settings look right, yet the console never shows the page for reviewing sessions.

The absent page belongs to risk detection, which checks agent sessions and flags high-risk ones. For it to appear in the console, every proxy must pass this path:

```text
/cma-server/console/features
```

Forwarding the path is only half of the requirement. The request has to keep the caller's `Authorization` header as well. Because the rule covers every proxy, the museum's developer inspects both layers: the path goes onto the reverse proxy's list, and neither layer may strip the header.